Ana writes the client side of an internal assistant. A shipping tool on another team's server sometimes returns a weight as a number and sometimes as a string, and her parsing code breaks unpredictably.

The Model Context Protocol (MCP) specification 2026-07-28 gives both teams a contract: a tool may include an `outputSchema`, a JSON Schema that describes its structured results. The schema is optional, but once a tool provides one, two rules apply. The server MUST provide structured results (the value in `structuredContent`) that conform to the schema. The client SHOULD validate structured results against it.

If the shipping team declares the weight property with `"type": "number"`, their server is obliged to return a number. Ana's client should then check each result against the schema and catch a mismatch before her code tries to use the value.